Elapsed times look inflated in a logistics company's tool that has an agent reconcile thousands of shipping records. The developer starts a stopwatch the moment a job is announced, yet sometimes nothing happens for a while afterwards.

The announcement and the start are separate events in Claude Managed Agents (beta). For a dynamic workflow run, the many-piece job an agent launches inside a multiagent session, `workflow_run.created` says the run exists. `workflow_run.status_running` says it is running, and it is sent when the run starts to execute, which can be a while after `created`. The stopwatch belongs on the first `workflow_run.status_running` for that `workflow_run_id`, with a waiting label shown until then.

The handler should not assume that running is the first status. A run that is idle (paused) from the start might get `workflow_run.status_idle` first.